**Q: Does add-variations in the Etsy plugin for Claude only handle size and colour, with one price across the listing?**

No on both counts. The `add-variations` skill in the Variations & Personalization for Etsy plugin adds variations, the options a buyer chooses among, and these can be size, colour, material or style, among others. Price is not shared either: every combination receives its own price and its own stock. A large blue shirt and a small red shirt can therefore differ in both figures on the same Etsy listing. The skill is used when a seller wants to add options, sizes, colours or different prices.